**The missing `.env` file**

Daniel maintains a booking service whose local configuration lives in a `.env` file that git ignores. When Claude Code creates a fresh working copy for a task, that file isn't in it, and he has written a small shell alias to copy it across. He has been scanning `settings.json` options for a switch that would do this for him.

The answer in Claude Code is a file rather than a setting. To copy gitignored files such as `.env` into new git worktrees, add a `.worktreeinclude` file to the project root.

The `worktree` object in `settings.json` covers other needs: `baseRef` picks the starting ref, `symlinkDirectories` symlinks directories from the main repository, and `sparsePaths` limits which directories are checked out. For copying ignored files, Daniel should leave those keys alone and create `.worktreeinclude` in the root of his project.